**`ant` inside WSL: install and one condition**

The `ant` CLI, the command-line tool for the Claude API, can be installed on a Windows computer inside Windows Subsystem for Linux (WSL). The curl command used on macOS and Linux applies there too:

```bash
curl -fsSL https://platform.claude.com/install/ant.sh | sh
```

One condition comes with this setup. If you sign in with the CLI inside WSL, run your code inside WSL as well, so that the code finds the sign-in.